**Q: ✓, ⚪, ✗ in the commercial-legal integration check. Meaning?**

They are the three states in which the cold-start-interview skill of Anthropic's Commercial Counsel plugin (anthropics/claude-for-legal) has Claude report each integration. ✓ means connected and tested. ⚪ means configured but not verified; it is used when there is no way to probe the connection, and it comes with a one-line how-to for confirming it in your MCP (Model Context Protocol) settings. ✗ means not found, and the report then names the manual alternative that the feature will fall back to and explains how to connect. If you set up a connector later, you can re-run the check:

```
/commercial-legal:cold-start-interview --check-integrations
```